Is the summary accurate, is its legal terminology right, is it condensed, does it match the other summaries in structure, is it easy to understand, and does it treat the arguments evenly? Those questions can guide a review of legal summaries written by Claude. In order, they correspond to six suggested success criteria: factual correctness, legal precision, conciseness, consistency, readability, and bias and fairness.